For months, a committee at a regional literacy nonprofit has been trying to write AI rules that cover tutors, fundraisers, finance and HR all at once, and nothing has been approved. Its IT lead, Farah, manages the Claude Enterprise account. An AI use policy for Claude, on Team or Enterprise, should start where the need is clearest: one program team, one type of data, one connector (a link that lets Claude read from a system such as Google Drive or Slack). Farah could write first for the fundraising team and its donor data, then add to the policy as staff bring new use cases and as Claude changes. Holding out for one comprehensive policy is how organizations stall, and the next product update would reopen it anyway.